**Q: Two options seem to give me what users actually typed in Cowork and Claude Code: OpenTelemetry logs and the Compliance API. Which one does Anthropic recommend?**

For session content, Anthropic recommends the Compliance API. You're right that there is overlap. OpenTelemetry logging, which streams per-event telemetry to a collector you run, can capture prompts and responses in addition to token, cost, and host metadata. Even so, the Compliance API is the recommended way to retrieve the content of Cowork and Claude Code sessions.

It returns retained per-session transcripts from Anthropic on request. You need a Compliance Access Key with the relevant scope, and the session endpoints serve Claude Enterprise data only. OpenTelemetry logging remains the option that delivers telemetry while activity is happening.